In a data pack workbook, the three financial statements are connected by formulas. Cash flow draws on both the income statement and the balance sheet, while the balance sheet links to the income statement where appropriate. References between tabs provide validation. Every subtotal and total is a formula, and no calculated value is typed in as a fixed number. These requirements belong to the workbook-building phase of the datapack-builder skill in the anthropics/financial-services investment-banking plugin.